Seven tools make up the set offered by one Claude marketplace connector for working with projects and deployments. Grouped by the subject in each name, one concerns documentation (`search_vercel_documentation`), two concern projects (`list_projects` and `get_project`), three concern deployments (`list_deployments`, `get_deployment` and `get_deployment_events`), and one concerns teams (`list_teams`). The connector that provides them is listed as Vercel, and it is Vercel MCP, Vercel's official MCP server.